A consulting firm's developer builds a review dashboard that pairs each employee question with Claude's answer by position: first message with second, third with fourth. Some conversations come out misaligned, and the system prompt column is always blank.

The dashboard draws on Inference hooks, the Claude Enterprise feature that sends governed requests to the firm's AI security server for allow or deny verdicts. A prompt frame's transcript is the conversation up to the current model call: message text, tool calls and their results, extracted attachment text, and prior turns. It never includes system prompts, tool definitions, Claude's hidden reasoning, or raw file bytes. Only a file frame, sent for covered files when **Check files** is on, can hold a file's bytes.

A turn whose every block is excluded is omitted entirely, so `user` and `assistant` entries may not alternate. The developer reads each entry's `role` and drops the system prompt column.